A maintenance step for your Claude Enterprise MCP tunnel may offer no instructions for the tool that you deploy with. If that tool is Argo CD, or `kubectl apply` with or without Kustomize, the gap has a defined answer. Use the commands built around `values.yaml` and the name `mcp-tunnel` (the defaults unless a step overrides them, with your install name swapped in if it differs). Those are the Helm instructions.